**Using Claude from Egypt, Nigeria and nearby countries**

Users in Egypt, Morocco, Tunisia and Algeria are in countries where Anthropic's assistant is offered. In West Africa, that holds for Nigeria, Ghana, Senegal, Côte d'Ivoire, Togo, Benin, Burkina Faso, Mauritania, Liberia, Sierra Leone, Gambia and Cabo Verde. Niger is listed apart from Nigeria, and Guinea apart from Guinea-Bissau, with all four covered. These entries appear in "Where can I access Claude?", the Claude Help Center article on where Claude can be accessed.